Railway, a cloud provider for developers listed in the Claude Marketplace, accepts four starting points for a deployment: GitHub, a local directory, a Docker image, or a one-click template. Its listing groups these under the heading "Deploy anything" and adds that deployments come with automatic TLS (Transport Layer Security, the protocol that encrypts network connections).